# How to get your first Claude Code settings files on a new machine

Claude Code takes its configuration from JSON keys called settings, which control things like the starting model, the commands it can run without asking and the files it can't read. It reads them from settings files, and each file applies to a different audience. A fresh installation creates none of these files, so finding nothing after you install is normal.

1. **Locate your home folder for Claude Code.** It is `~/.claude`, the `.claude` folder in your home directory. Windows users should read `~/.claude` as `%USERPROFILE%\.claude`.

2. **Create the user file.** Either write `~/.claude/settings.json` yourself or save a user setting, such as the theme, and Claude Code writes the file for you. A hand-written file that picks a default model looks like this:

   ```json
   {
     "model": "claude-opus-5-5"
   }
   ```

3. **Check the project for a shared file.** A repository whose team already uses Claude Code may include a committed `.claude/settings.json`. When there is none and you want one, create it at that path in the project folder.

4. **Let the project local file appear, or create it.** Claude Code writes `.claude/settings.local.json` when you give a standing approval on a permission prompt, for example by choosing "Yes, and don't ask again" for a Bash command. If you make the file by hand instead, add it to `.gitignore`.

5. **Leave managed settings alone.** Your organization deploys them, and you neither create nor edit them.